`[gatewayDiscovery] skipped` is a line that Claude Code writes to the debug log of a `claude --debug` session. It appears when neither the `Authorization` nor the `x-api-key` header value resolves, in which case Claude Code skips gateway model discovery, the startup `/v1/models` query that feeds the `/model` picker. Supplying a credential only through `ANTHROPIC_CUSTOM_HEADERS` doesn't avoid the skip.